**Market size figures in industry reports are so often inflated or out of date. Does Anthropic's sector-overview skill do anything about that?**

Three of its notes address the problem. The sector-overview skill, part of the market-researcher plugin in anthropics/financial-services, tells Claude to source all market size data by citing the research firm or the methodology behind it. It also tells Claude to "Distinguish between TAM hype and realistic addressable market", where TAM stands for total addressable market. Because sector overviews age fast, Claude is further told to note the date and to flag data that may be stale. The repository's README adds that users remain responsible for verifying outputs.